Hermoso Ad Research, a plugin in the Claude marketplace, searches organic content on five platforms: TikTok, Instagram, YouTube, Reddit and Threads. Organic content means posts that are not paid ads. This search sits alongside the plugin's reading of competitors' running ads in ad libraries, and both serve its aim of researching what already works in a market.